A patent-search firm wrote a watchdog that pages an engineer whenever a job claims to be busy while no worker is doing anything. It fires constantly on healthy jobs.

The jobs are dynamic workflow runs in Claude Managed Agents (beta) multiagent sessions, where the agent spreads many-piece work across threads, each with its own context. What the watchdog sees is normal. A running run holds the session at `running` even when none of its threads is working. The only `session.status_idle` that arrives in that state carries `requires_action`, meaning no thread is working and one is waiting on your client.

The reverse assumption fails too. An idle run doesn't hold the session at `running`, so once every open run is idle, the session can report `idle` at the budget (`budget_reached`) or after an interrupt. An `idle` session can therefore still have open runs.